It took Noor three weeks to get the setup on one Kubernetes cluster exactly right. She is a site reliability engineer at a retail chain that runs many clusters on Ankra, and she now wants the same arrangement available elsewhere without rebuilding it by hand.

The Ankra plugin for Claude offers this slash command:

```
/ankra-profile
```

It captures a working cluster stack as a stack profile for the fleet, meaning the wider set of clusters. The profile has two stated properties. It is reusable, so the captured stack can serve again, and it is parameterised, so it takes parameters instead of being a fixed copy.

The starting point is a stack that already works, which matches Noor's situation. She runs `/ankra-profile` for the stack she tuned, and the result is a profile for the rest of her fleet.